A solo general counsel, stretched across two deals, hopes an AI tool can chase consents, submit filings and rule on which items can wait until after closing.

The closing-checklist skill in Anthropic's claude-for-legal corporate-legal plugin does none of those things, and it states three limits. First, it does not obtain consents, file forms or draft documents; it tracks that they need to happen. Second, it does not decide what is blocking. The purchase agreement decides that, and the skill reads the agreement. Third, in its own words, "It doesn't close the deal. It tells you when you can."

In practice, the counsel or the responsible party still requests each consent and makes each filing, then records progress with `/corporate-legal:closing-checklist` followed by the item ID and new status. A question about whether an item holds up closing goes back to the purchase agreement's text.